Linked billing (beta on the Claude API) keeps the customer's controls on Anthropic's pages instead of inside the developer's product. Customers approve the app there, set any spend cap for it there, and unlink it there, and Anthropic also emails them. Once an app is approved, the customer uses the Linked platforms page at platform.claude.com/keys/linked-platforms to change the cap or to unlink the app.